# Reply to a teammate: "My token is valid, so why does the build job get a 401?"

Hi Priya,

You wrote that the build job calls the Claude API through the Python SDK, that `ANTHROPIC_AUTH_TOKEN` holds a good token, and that every call still returns 401 `authentication_error`. The 401 itself narrows things down. When the Python or TypeScript SDK finds no credential at all, it fails locally before any request goes out, and your code never sees a 401. Since you did receive one, the job sent something and the API rejected it.

My guess is the old `ANTHROPIC_API_KEY` that is still defined in the job's settings. With both variables present, the API key wins over the token, and some older major versions of the SDKs send both headers. We deleted that key last month. A deleted key earns a 401, as does a revoked one or one with an invalid format, so the good token doesn't help.

Remove the variable you don't mean to use, which here is the key:

```bash
unset ANTHROPIC_API_KEY
```

If you would rather run the job on an API key, do the reverse: put a current key in `ANTHROPIC_API_KEY` and unset `ANTHROPIC_AUTH_TOKEN`.

Please also take out the rerun loop you added. A 401 is not retryable, so a second attempt with the same key is rejected the same way.

For your own machine, no credential has to appear in code. Either set `ANTHROPIC_API_KEY` in the environment, or run `ant auth login` with the `ant` command-line tool and leave the client constructor empty. Those two are the usual fixes for a 401.